A solo immigration lawyer added a community-written skill months ago, never uses it, and wants it gone from her machine entirely. She installed it through the Legal Builder Hub, the plugin in Anthropic's claude-for-legal GitHub repository that finds and installs community legal skills.

The hub's `uninstall` skill, headed `/uninstall`, covers this case. It removes a community skill that was installed via the hub, and its argument is the skill's name, shown in the argument hint as `[skill name]`. It is meant for requests such as "uninstall [skill]" or "remove this skill", where the user wants full removal rather than just disabling. Its description says that it confirms before deleting files, refuses to touch first-party plugin skills, and logs every action.